**A job finishes while a request is still in flight**

You have just sent a request marking a build as `running`, and the build completes before Claude has responded. Appending the outcome in its own extra `user` message won't work: back-to-back `user` messages are merged by the Claude Messages API, which leaves both results together. Keep the output until the response returns, then include it in the following message. This is the async tools rule that a Claude response must sit between two results for one call.